Two developers at a pet-sitting marketplace disagree in code review: one reads the verdict on an agent's action from the outer level of the event, the other digs into a nested object, and each suspects the other is wrong. Both are right for calls that Claude Managed Agents (beta) evaluated under the `auto` permission policy, where the server decides each call:

```json
{
  "evaluated_permission": "deny",
  "evaluation": {
    "type": "auto",
    "evaluated_permission": {"type": "deny", "reason_code": "high_risk"}
  }
}
```

When `evaluation.type` is `"auto"`, `evaluation.evaluated_permission.type` repeats the top-level `evaluated_permission` string, so either path gives the same outcome. The nested object adds a `reason_code` on `ask` and `deny` outcomes. That code belongs in branching logic and audit records. It is not meant for display, so pet owners using the app should see a message the team writes instead of `high_risk`.